**Pushing a self-registering MCP server through device management**

A school district's endpoint engineer deploys Claude Desktop settings through MDM rather than the Enterprise Admin Console. She needs to add a remote MCP server whose identity provider lets apps register themselves, and she has no client ID to paste. In an MDM or bootstrap configuration, she adds this key to the server's `managedMcpServers` entry:

```json
"oauth": true
```

Claude Desktop then registers its own public client through dynamic client registration and lists a single redirect URI for it, normally `http://127.0.0.1:53280/callback`.

Leaving the key out can have the same effect. An `http` or `sse` entry that has no `oauth`, no `headersHelper` and no `Authorization` header is treated as `"oauth": true` when its server asks for authentication. All three must be absent for that default to apply.